A Claude Tag session runs on one environment, the sandboxed compute configuration that a Slack channel's sessions use. This limit shapes how an admin broadens network access. When creating a new organization-shared environment with a more permissive level, the admin copies whatever the work still needs from the current environment into the new one. The setup script and the environment variables are examples of what to carry over.